**A policy value you never set appears on your custom tool**

You may find that a Claude Managed Agents API response lists a permission policy on a custom tool you defined without one. That has been expected behavior since December 9, 2026, when custom tools gained permission policies: tools lacking a policy are shown as `always_allow`. If you manage your agents with the `ant` CLI, the release called for an update to `ant` ahead of the next `ant apply`.